**Checklist: making an existing eval script feed the hill-climbing report**

You have a script that scores a Claude-powered app, and you want it to write the default layout of the eval hill-climbing loop (`/claude-api hillclimb`), which the report generator reads directly. Check these points against your output.

1. **Write timing.** `results.jsonl` takes one JSON line per case per rep (one repetition of a case). A script that dumps everything at the end should append each line as its case completes, so a crash keeps the finished work.
2. **Identifier.** A column called `id` or `case_id` can stay, because the report adapter accepts both in place of `prompt_id`.
3. **Performance keys.** These get no such tolerance. Rename yours to `latency_s`, `tool_calls`, `web_searches` and `usage`, with `input_tokens` and `output_tokens` inside `usage`.
4. **Scores.** `grade` may be a bool, a number or a `{metric_id: number}` dict. A judge's reasoning goes in the optional sibling `explanation`, keyed by metric id.
5. **Prompt and grouping.** Put the complete prompt text in `prompt`, since the report displays it. Order `tags` so the primary grouping key is `tags[0]`.
6. **Transcripts.** Save each conversation verbatim as `traces/<id>_rep<k>.json`, a JSON list of `{role, content, thinking?, name?}` turns. Map your roles onto `system`, `user`, `assistant`, `tool_call` and `tool_result`.

A converted row looks like this:

```json
{ "case_id": "case_08", "rep": 1, "prompt": "...full prompt text...",
  "tags": ["billing", "hard"],
  "grade": {"pass": 0, "quality": 5.5},
  "explanation": {"quality": "Correct but skips the refund step."},
  "model": "claude-opus-5-6",
  "latency_s": 9.8, "tool_calls": 1, "web_searches": 0,
  "usage": {"input_tokens": 900, "output_tokens": 350} }
```